Thirteen tools fall into four areas of ClickUp work. Tasks and comments account for five: `getTaskById`, `createTask`, `updateTask`, `searchTasks` and `addComment`. Spaces and lists have three, namely `searchSpaces`, `getListInfo` and `updateListInfo`. Time tracking has two, `getTimeEntries` and `createTimeEntry`, while documents have `readDocument`, `updateDocumentPage` and `createDocumentOrPage`. Together they make up the tool list of the ClickUp plugin in the Claude marketplace on claude.com.